At one mobile game studio, two leading ad concepts took about a quarter of total spend and produced the highest return on ad spend, while 90% of the studio's spend went to ads from a single AI-driven supplier. Anthropic's case study reported these numbers for ads generated by Sett and powered by Claude.